A solutions architect at a travel booking company is sketching a plan to let support staff see travelers' pages live. Before estimating the work, she needs to know which pieces exist and which one her team must host.

The Zoom plugin's customer support co-browsing guide (in `partner-built/zoom-plugin` of the GitHub repository anthropics/knowledge-work-plugins) lays out an architecture for the Zoom Cobrowse SDK with three parts.

The customer browser is where the customer views the form or page, shares a PIN and gets assistance. The support agent views the customer, provides guidance and draws annotations. These two sides are kept in sync with each other.

The third part is labeled "Your Auth Server", meaning the developer's own server. It generates JWTs (signed JSON Web Tokens), logs sessions and tracks agents, and both the customer side and the agent side connect to it.